`SMART_RECORDING` is one of the AI Companion features available through the Zoom Meeting SDK for Windows. It provides AI-enhanced recording, and the asset it generates is a recording with AI insights. The Windows AI Companion guide, which ships in the partner-built Zoom plugin for Claude within Anthropic's knowledge-work-plugins repository, lists it in a summary table after `SMART_SUMMARY` and `QUERY`. Like the other AI Companion features, it has to be enabled in Zoom account settings.